A site reliability engineer tests the company's start-up script by hand and it works. When Claude Code runs the same script for a background session, a helper tool called by its short name can't be found. The tool lives in a directory that his shell profile adds to `PATH`.

A corporate launcher configured with `CLAUDE_CODE_PROCESS_WRAPPER` (Claude Code v2.1.208 or later, ignored on Windows) can start with a `PATH` that lacks the directories a shell profile contributes. For that reason the launcher contract says to call other programs by absolute path. He replaces the short name with the full location:

```bash
#!/bin/sh
/opt/corp/bin/setup-network
exec "$@"
```

The same change applies to every other program the script calls before it reaches `exec "$@"`.